**Q: New admin here. What's the difference between the allowlist and the blocklist for Claude in Chrome?**

They answer opposite questions. The allowlist names the sites Claude is permitted to access; you add a site there to let Claude work on it. The blocklist names sites Claude should never access, regardless of other settings. Claude already has default blocked categories of sites, and your blocklist adds an extra layer of protection beyond them. Owners on Team and Enterprise plans configure both lists, which apply to the Claude in Chrome browser extension and to the Claude Cowork browser built into the Claude Desktop app. Use the blocklist for any site that must stay off limits whatever else is configured.